Client-side tools in the Claude API, such as the bash tool and the text editor tool, come with no sandbox hosted by Anthropic. A client-side tool is one whose actions are performed by the developer's code after Claude requests them in a `tool_use` block. Any sandbox for those actions is the developer's to host. For the bash tool, a container or a virtual machine is an example of such a sandbox.